**Q: I expected the commercial-legal nda-review skill to come with standard positions on NDA terms, but a colleague says it has none built in. Is she right?**

She is. The nda-review skill in Anthropic's claude-for-legal repository "does not ship with default positions on NDA terms." The reason it gives is that the law, the market and each team's risk tolerance vary too much for hardcoded defaults to be safe. What makes a non-disclosure agreement (NDA) GREEN, YELLOW or RED comes instead from the team's own playbook, recorded under `NDA triage positions` in `~/.claude/plugins/config/claude-for-legal/commercial-legal/CLAUDE.md`, which Claude is told to read before it triages anything.